Users of a screenwriting app stare at a spinner while Claude composes a long scene for an `insert_scene` tool. The developer assumes that watching the argument form live requires some special API and goes looking for one.

The Messages API is the one to use. It is the API listed as supporting fine-grained tool streaming on Claude Platform, with status Available for all models. The feature sends tool input as it is generated, skipping server-side buffering and JSON validation. With the Python SDK:

```python
client = anthropic.Anthropic()

with client.messages.stream(
    model="claude-opus-5-6",
    max_tokens=1024,
    tools=[{
        "name": "insert_scene",
        "description": "Insert a scene into the script",
        "eager_input_streaming": True,
        "input_schema": {
            "type": "object",
            "properties": {"scene": {"type": "string"}},
            "required": ["scene"],
        },
    }],
    messages=[{"role": "user", "content": "Write the rooftop scene."}],
) as stream:
    for event in stream:
        if event.type == "content_block_delta" and event.delta.type == "input_json_delta":
            print(event.delta.partial_json, end="")
```

The joined fragments may be invalid or incomplete JSON, so guard any parse.